Section 5.2 Exclusion Criteria of the NIH-FDA Phase 2/3 clinical trial protocol template sets a condition on excluding specific populations, such as elderly or pediatric populations, women or minorities. The protocol must provide a clear and compelling rationale and justification establishing that inclusion is inappropriate with respect to the health of the participants or the purpose of the research. The template also tells writers to include a statement regarding equitable selection or justification for excluding a specific population. Anthropic's clinical-trial-protocol skill in anthropics/healthcare contains this template.